For better performance on large C and C++ codebases, one Claude Code plugin lists background indexing among its key features. Three others sit alongside it: automatic code formatting, real-time diagnostics and linting, and code intelligence with IntelliSense and symbol navigation. This feature list comes from the Claude plugin marketplace entry for Clangd LSP, which connects Claude Code to clangd, the official LLVM/Clang language server.